**Supported models for OpenAI SDK compatibility**

OpenAI SDK compatibility on the Claude API lets an official OpenAI SDK call these 20 models:

- Fable: `claude-fable-5-2`, `claude-fable-5-1`, `claude-fable-5`
- Mythos: `claude-mythos-5-2`, `claude-mythos-5-1`, `claude-mythos-5`, `claude-mythos-preview`
- Opus: `claude-opus-5-6`, `claude-opus-5-5`, `claude-opus-5`, `claude-opus-4-8`, `claude-opus-4-7`, `claude-opus-4-6`, `claude-opus-4-5-20251101`
- Sonnet: `claude-sonnet-5-6`, `claude-sonnet-5-5`, `claude-sonnet-5`, `claude-sonnet-4-6`
- Haiku: `claude-haiku-5-5`, `claude-haiku-4-5-20251001`

The chosen identifier goes in the request's `model` field, replacing the OpenAI model name.